Someone who wants to see Claude.ai rate limit usage while working in Claude Code can have a statusline script show it. The data spans a 5-hour window and a 7-day window, with a `used_percentage` value and a `resets_at` value reported for them. Scripts get these numbers from the `rate_limits` field, which arrived in the Claude Code 2.1.80 release.